Plain language, ASD-STE100, AP journalism, GOV.UK and Orwell's rules are writing styles available to AI agents as skills in portable SKILL.md files. These five appear by name in a Claude marketplace listing, which places them in a group of 9 "measurable frameworks." The plugin that this listing describes is Writing Skills.